An intake coordinator spends her afternoons tying records together: this client belongs to that case, this business is a party to it, these colleagues are working on it. She wants to know which of these links Claude can make.

The 8am MyCase plugin connects Claude to MyCase, 8am's legal practice management software, and lists the tools, or named actions, available to Claude. Those for linking people and companies to records include `add_clients_to_case`, `add_clients_to_company`, `add_companies_to_case`, `add_staff_to_case`, `add_staff_to_event` and `add_staff_to_task`. The plugin also offers `convert_lead`, for the leads her firm keeps in MyCase. She asks in plain language, for example to put a colleague on a hearing already in the calendar. Adding and updating records requires the Advanced MyCase plan, and each request runs under her own MyCase permissions.